**Detecting when an agent's history has been summarized**

A long-running Claude Agent SDK session accumulates context, and once it nears the auto-compact window the SDK frees room on its own by condensing older history into a summary. Recent exchanges and key decisions are kept. An application can notice this moment by watching the message stream for a system message, meaning `type: "system"`, whose subtype is `"compact_boundary"`. The class to look for differs by language: in TypeScript it is the dedicated `SDKCompactBoundaryMessage` type, and in Python it is a `SystemMessage` carrying that subtype.